`client.user_profiles.list(**params)` and `client.user_profiles.delete(user_profile_id)` are the Anthropic Python SDK methods for enumerating and removing user profiles. The `list` method issues GET /v1/user_profiles, and its return type is `SyncPageCursor[UserProfile]`, a page of `UserProfile` objects. The `delete` method issues DELETE /v1/user_profiles/{user_profile_id}, and its return type is `DeletedUserProfile` rather than `UserProfile`. Below, `client` is the SDK client and `params` holds the request parameters.

```python
page = client.user_profiles.list(**params)
deleted = client.user_profiles.delete(user_profile_id)
```